Priya leads a four-person frontend team, and every afternoon someone in the release channel asks whether the latest Vercel deploy went through. She opens the Vercel dashboard, copies a few log lines, and pastes them back into the conversation. She would like teammates to get that answer without waiting for her.

Claude Tag's Vercel connector fits this need. Once an admin connects Vercel to Claude Tag, Claude can check Vercel deployment status and logs in any channel where the connector is on. The condition matters, because the ability follows the connector's reach. The admin adds it under Organization settings > Claude Tag > Claude's connectors, using an access token created in Vercel, and pairs it with the Vercel plugin from Anthropic's plugin marketplace so Claude knows how to call the API. Priya's teammates can then mention @Claude in the release channel and ask about a deployment.